**Matching a workload to a model for a Managed Agents agent**

High-volume, real-time tasks point to the fastest option for a Claude Managed Agents agent, `claude-haiku-5-5`. Coding and agent work where efficiency matters fits `claude-sonnet-5-6`. Long-running agents, knowledge work and coding that call for powerful intelligence match `claude-opus-5-6`. The most ambitious projects in coding, enterprise workflows and the sciences are what `claude-fable-5-2` was built for. The choice is passed as `model` in the beta Create Agent request, `POST /v1/agents`, with `managed-agents-2026-04-01` in the `anthropic-beta` header.